A reporting job that Sofia built lists who created each document in her organization's Claude projects. It ran well for weeks and then crashed on one record while trying to read an email address from an empty value.

Her job calls the Claude API compliance endpoint `GET /v1/compliance/apps/projects/documents/{document_id}/metadata`. In its response, `user` holds information about the document's creator: `id`, a tagged user ID, and `email_address`.

```json
"user": {
  "id": "user_01WxYzAbCdEfGhJkMnPqRsTu",
  "email_address": "jane.doe@example.com"
}
```

The field is an object or null. It is null in two cases: the creator's account has been deleted, or the creator is no longer a member of an organization that the key may read. Sofia's code should check `user` for null before reading `id` or `email_address`, and show a placeholder in the report when no creator is returned.